**Decision guide: is the Shadcn UI plugin a match for your work?**

Three questions help in weighing Shadcn UI, a plugin found in the Claude marketplace on claude.com. Each can be answered from what its listing states.

**1. Are you working with shadcn/ui components?** The plugin is a server for the Model Context Protocol (MCP), and shadcn/ui components are its stated subject. If those are the components you want an AI assistant to work with, the plugin addresses them directly.

**2. Is the material you need among what it offers?** The listing names four things that AI assistants can reach through the server:

- source code for the components
- demos
- blocks
- metadata

A developer who wants an assistant to consult a component's source code will find that need on the list. So will someone who wants the assistant to look at a demo, a block, or the metadata.

**3. Do you want to know who is behind it?** Janardhan Pollle is named as the maker of Shadcn UI. The plugin's developer tier is Verified, a label that the Claude marketplace gives to plugins from developers whose identity Anthropic has verified. As defined there, the label is a statement about the developer's identity, so it answers the question of who supplied the plugin.

When the answers fit, the next step is the "Add to Claude" link on the Shadcn UI listing, which opens in a new tab.